**When cache diagnostics have no record of the earlier request**

Prompt-cache diagnostics in Claude's beta Messages API (`POST /v1/messages`) explain a cache miss relative to the request identified by `diagnostics.previous_message_id`. Sometimes the API holds no stored record of that earlier request. Such an outcome is not evidence that anything in the new request was altered. The response reports it through `diagnostics.cache_miss_reason`, using the object `BetaCacheMissPreviousMessageNotFound`, whose `type` is `"previous_message_not_found"`.